**Q: Refusals, fallback, fallback credit: are these three names for one Claude Platform feature?**

They are three related things, all concerned with requests that get refused. A refusal is the response that comes back when the Claude API refuses a request, and it has defined fields and a category. Fallback lets another model take over the refused request, either server-side through the `fallbacks` field or client-side through SDK middleware. Fallback credit involves a credit token that a refusal can carry, and redeeming it depends on what the retry matches.

Each one has its own fields, rules and limits, which Anthropic documents in the "Refusals and fallback reference". A separate guide, "Refusals and fallback", explains the concepts and how to handle them.